**`get-iam-policy` on a Google Cloud KMS key**

`get-iam-policy`, under `gcloud kms keys`, is the command for checking the grant on a Google Cloud KMS key that serves as a customer-managed encryption key (CMEK) with Anthropic. The grant in question is the one made to Anthropic's service account. Pass the key name, then the project ID, region and key ring name as flags:

```bash
gcloud kms keys get-iam-policy <your-key-name> \
  --project=<your-project-id> \
  --location=<region> \
  --keyring=<your-keyring-name>
```